**Q: Which API endpoint lists what Claude saved with the memory tool?**

You don't need an endpoint. The Claude API memory tool (`memory_20250818`) is client-side: Claude makes the tool calls, and your application stores the data, so you read your own backend directly. The Claude Cookbook's context engineering notebook does this in Python with `MemoryToolHandler`, its own file-backed handler class, whose `base` attribute is the directory behind `/memories`:

```python
memory = MemoryToolHandler()
# ... run a session that uses this handler ...

for f in sorted(memory.base.iterdir()):
    content = f.read_text()
    print(f.name)
    for line in content.split("\n")[:10]:
        print(f"  {line}")
```

After the demo's first session, this inspection showed one file, `aging_model_organisms_comparison.md`. With a different storage backend, you inspect it by whatever means that backend offers.